To let Claude use one set of repositories in one channel and a different set in another, a Claude Tag admin doesn't create several GitHub links. A single link for the Claude organization is enough. After it exists, the admin selects repositories for each workspace and channel, and Claude reaches them through its own GitHub identity, the Claude GitHub App.